Nightly rebuilds of a weather-app team's container pull in the newest version of every dependency. One engineer argues that pinning and scanning can wait, since a tampered package would surely trigger a warning from Anthropic. The container is the sandbox image for a self-hosted environment on Claude Managed Agents (beta).

No such warning should be expected. Anthropic inspects neither the sandbox image nor the runtime and cannot verify the worker build, so a supply-chain compromise in the image is not detectable from Anthropic's side. Image quality and runtime hardening belong to whoever self-hosts.

The team takes on dependency review itself and hardens the runtime: it drops unnecessary Linux capabilities, runs as a non-root user and uses a read-only root filesystem. It also restricts outbound traffic to the endpoints its tools require, because without egress restrictions a compromised tool execution can reach arbitrary external hosts.